Having settled on Claude Mythos 5.2 for a materials-science literature assistant, a lab's developer now has to choose where to call it. Conversations run long, and she wants a platform where the model's use of its earlier reasoning is a listed feature. That feature is preserved thinking, which determines which thinking blocks sent back from previous turns the model can use.

Claude Mythos 5.2 and Claude Mythos 5.1 are listed with it in five places: the Claude API, Claude Models on Google Cloud (Anthropic managed), Claude Models on Google Cloud (Google managed), Amazon Bedrock (bedrock-runtime), and Microsoft Foundry (hosted on Anthropic).

Three platforms have no such listing for either model: Amazon Bedrock, Claude Platform on AWS, and Microsoft Foundry (hosted on Azure). If the lab prefers AWS, bedrock-runtime is the route that lists these two models, through the Messages API.